**What belongs in the system prompt of a specialist subagent in Claude Managed Agents?**

Two things: a narrow scope and a fixed report format. In a multiagent session (beta), each specialist has its own `system` prompt, set on `client.beta.agents.create` in the Python SDK.

For a concurrency reviewer, limit it to the files it is pointed at. Have it report each finding as file:line, the interleaving that triggers it and a suggested fix, or say plainly that it found none.

A test writer gets a different boundary and format:

```python
system="Write focused tests for the behavior you are given, run them with the command you are given, and report pass/fail, the relevant output, and the paths of files you added. Do not edit non-test code; if the code under test looks wrong, report that instead.",
```